**Turning on history import and its banner in Claude Desktop**

History import in Claude Desktop's managed configuration is off by default: neither the import banner nor the import actions are active until an administrator switches the feature on. That switch, a boolean that starts as `false`, is `claudeAiImport.enabled`. A second setting decides when the banner appears, choosing among `off`, `detect`, and `show`, with `off` as the default; its name is `claudeAiImport.bannerBehavior`. Both subfields were introduced on 2026-08-11 in v1.28929.0. This JSON enables import and selects `show` for the banner:

```json
{
  "claudeAiImport": {
    "enabled": true,
    "bannerBehavior": "show"
  }
}
```